**Does Zoom's API need a different call for recurring meetings, sign-up meetings and personal rooms? I'm new to this and looking at the Zoom plugin for Claude.**

One helper covers all three. The Zoom plugin lives at `partner-built/zoom-plugin` in Anthropic's knowledge-work-plugins GitHub repository, and the meeting lifecycle example in its rest-api skill shows three common patterns for the Zoom REST API: a recurring meeting series, a meeting with registration, and a PMI (personal room) meeting. Each pattern builds a different meeting object and passes it to the same `createMeeting(accessToken, meetingData)` function:

```javascript
async function createMeeting(accessToken, meetingData) {
  const response = await fetch('https://api.zoom.us/v2/users/me/meetings', {
    method: 'POST',
    headers: {
      'Authorization': `Bearer ${accessToken}`,
      'Content-Type': 'application/json'
    },
    body: JSON.stringify(meetingData)
  });

  if (!response.ok) {
    const error = await response.json();
    throw new Error(`Failed to create meeting: ${error.message}`);
  }

  return await response.json();
}
```

The differences lie in the object's fields, such as `type`, `recurrence` and `settings`.